# Timeline: ideation, risk and impact in the Skill 9 workflow

Skill 9 of the scientific-problem-selection skill (Bio-Research plugin, Anthropic's knowledge-work-plugins repository) gives two overall estimates for its complete workflow: 1 week of focused full-time work, or 4-6 weeks spread around other commitments. Iterating adds 50% more time, and the framework argues that this one-time investment saves years of potential missteps. It also attaches approximate durations to individual phases. The three that follow the preparation phase are listed here.

**Phase 2, Ideation (Skill 1): about 1 week.** Working through intuition pumps and steering around common ideation traps, the user generates 2-3 project ideas. A preliminary literature search calibrates scope before the most promising idea is chosen. Outputs are a 2-page Problem Ideation Document, 10-15 key papers and a preliminary novelty and feasibility assessment.

**Phase 3, Risk Analysis (Skill 2): about 3-5 days.** All assumptions are extracted, sorted into biological or technical, and scored for risk (1-5) and time to test. High-risk late-reading assumptions are identified, go/no-go experiments are designed and mitigation strategies are developed. The phase produces a 2-page Risk Assessment Matrix, the full assumption analysis table, the top 3 high-risk assumptions with mitigation plans, the experiment designs and a revised timeline with decision points.

**Phase 4, Impact Assessment (Skill 3): about 2-3 days.** The project type is categorized and a suitable optimization function is selected. The user scores the project on both axes, compares it to benchmarks, articulates value system alignment and plans communication for different audiences. A literature step studies the framing and evaluation of high-impact exemplars, benchmarks potential impact and clarifies field expectations. A 2-page Impact Assessment Document results.

Phase 4 can extend the schedule. A project that does not score MEDIUM-HIGH on at least one axis goes back to Skill 1 for a higher-impact angle.